outstanding is a component of the Wingspan plugin for Claude that is run with the name of a single onboarding requirement. It then lists the contractors who still have that requirement outstanding. Examples of such a requirement are a W-9, a certificate of insurance and a background check.